Fetching the members who asked for one directory connector from a shell takes a GET request with three headers: the API version, the required beta header, and a bearer token.

```bash
curl https://api.anthropic.com/v1/organizations/connector_requests/$DIRECTORY_CONNECTOR_ID/requesters \
    -H 'anthropic-version: 2026-10-21' \
    -H 'anthropic-beta: ce-connectors-2026-09-16' \
    -H "Authorization: Bearer $ANTHROPIC_API_KEY"
```

This command calls the Claude API's List Connector Request Requesters endpoint. As part of the beta Connectors API, it works for Claude Enterprise organizations only, and not where HIPAA readiness is enabled.